The assistant inside a video editor exposes 140 commands, from trimming clips to adjusting color. On Claude Opus 5.5 the developer wrote a router that guessed which 20 commands mattered and marked only those for schema enforcement. Wrong guesses left useful commands unenforced.

That router worked around a complexity limit on strict tool use, the feature enabled by `strict: true` on a tool. Claude 5.5 and earlier models allow 20 strict tools in a request. Claude Opus 5.6 allows 256, so all 140 fit. The limits on optional parameters and union-type parameters don't apply on Claude Opus 5.6 either.

```python
tools=[{**tool, "strict": True} for tool in tools]
```

This Python line is safe only for custom tools whose `input_schema` meets the other JSON Schema limitations, which remain in force. Every object, for example, must set `additionalProperties: false`, and most keywords that aren't part of JSON Schema return a 400 error.